Claude Opus 4.6 and Claude Sonnet 4.6 use a tool use system prompt of 497 tokens with `tool_choice` of `auto` or `none`, and 589 tokens with `any` or `tool`. Claude Opus 4.5, Claude Sonnet 4.5 and Claude Haiku 4.5 use 496 and 588 tokens respectively. The Claude API adds this prompt automatically, and the counts assume at least one tool. Claude Sonnet 4.5 is retired except on Amazon Bedrock (bedrock-runtime).